Claude Cookbook, at platform.claude.com/cookbook, shows in detail how to implement five common tasks with the legacy Usage and Cost API for Claude Console organizations. Daily usage reports track trends in token consumption. Cost attribution allocates expenses by workspace for chargebacks. Cache efficiency work measures and optimizes prompt caching. Budget monitoring sets up alerts for spending thresholds. CSV export generates reports for finance teams.